An unconditional update is a Claude Managed Agents (beta) agent update sent without `version`. It applies whatever version the agent is currently at. This fits declarative apply loops in which the loop owns the agent, for instance a CI job that syncs checked-in agent definitions. The drawback is silence: when two concurrent updates set the same field or `metadata` key, the later value is kept and neither caller gets an error. In Python:

```python
unconditional_agent = client.beta.agents.update(
    agent.id,
    description="Writes and reviews code.",
)
```